# How to define usage tags for Claude Desktop on 3P

Usage tags (beta, Claude Desktop 18.57950.1 or later) are labels that you define as an administrator of Claude Desktop on 3P and that users fill in, so that cost can be broken down by label. Each tag is one object in the `usageTags` array.

1. **Name the tag.** A `name` holds up to 64 characters, drawn from letters, digits, dots, hyphens, and underscores.
2. **Decide whether projects need it.** Setting the optional `required` field to `true` means that users must fill in the tag to create a project.
3. **Choose a fixed list or free text.** The optional `values` field lists the choices offered to users, at most 1,000 values of up to 80 characters each. Leave it out and users type any text. From Claude Desktop 20.10192.0, the in-app configuration window accepts values typed one per line, or added from a file with **Import CSV**.
4. **Extend the tag beyond projects if you want to.** The optional `chatsAndSessions` field governs chats, sessions, and scheduled tasks that aren't in a project. It takes `off`, `optional`, or `required`, and defaults to `off`. Versions before 19.28495.1 ignore it.

The following setting combines these steps:

```json
{
  "usageTags": [
    {
      "name": "client",
      "required": true,
      "chatsAndSessions": "required",
      "header": "X-Client"
    },
    {
      "name": "team",
      "values": ["Audit", "Tax"],
      "chatsAndSessions": "optional"
    }
  ]
}
```

Here `client` is free text and mandatory for new projects, while `team` offers two choices and can be skipped. The `header` field, which also needs 19.28495.1 or later, names the request header that carries the `client` value to the model provider. It must never name a header that carries a credential.